**Who can run the move, and with which tooling?**

Picture an engineer whose access covers only the `cma` namespace and whose laptop has a Helm 4 build older than 4.1.1. That engineer misses two requirements for taking self-hosted Claude Managed Agents sandboxes on GKE to Agent Sandbox `v1beta1`. The procedure, which patches objects across the whole cluster and edits custom resource definitions, calls for cluster administrator rights. On the tooling side, the accepted choices are Helm 3 or Helm 4.1.1 and newer.